Prompt caching is a feature of the Claude API that makes Claude's responses faster and text generation cheaper. It works by saving the computational work that Claude did on a previous request and reusing that work when the same content arrives again. The benefit depends on repetition: an application gains from prompt caching only when it sends the same content to Claude repeatedly, and cached content lives for 5 minutes by default.